Turning off Anthropic Human Review for a workspace starts an irreversible record of Anthropic personnel access on Claude Platform and on Claude Models on Google Cloud (Anthropic managed). On those platforms and on Claude Platform on AWS, the record also starts when a workspace gets the Enterprise Frontier Safeguards (EFS) beta or a customer-managed key. It begins workspace by workspace and is limited to covered data. If you offer EFS to customers, the organization carrying their traffic, and only that one, has different rules. This record is Access Transparency.